**I've estimated off standard cost for years. Why would Claude for Manufacturing insist on actual cost for scoring a bid?**

Because the two numbers answer different questions, and the `customer-inquiry-intake` skill chooses between them on purpose. Standard cost records what a job was planned to cost. Actual cost, read from a closed work order, records what it did cost, and that is the figure that shows whether the last job of that kind made money. The skill's bid/no-bid reference illustrates the gap with a part family that consistently runs 30% over standard: the plant loses money every time it wins that work, and standard cost will never reveal it. The actual figures come from closed work orders on comparable prior jobs in the ERP (NetSuite or Infor M3).